The shape of the task is a good guide to choosing between the two Claude models released on December 21, 2026. A well-scoped coding, agent, or enterprise workload matches Claude Sonnet 5.6 (`claude-sonnet-5-6`). Long-running agentic coding or knowledge work matches Claude Opus 5.6 (`claude-opus-5-6`). Picking the latter means accepting data retention of 30 days, except where the organization is eligible to use that model with zero data retention (ZDR).